Mei-Ling has just added a catalog file to her Claude Code plugin's repository and her finger is hovering over the push. Her usual way of catching mistakes is to push, ask a teammate to try installing, and wait for a complaint.

Claude Code offers a check she can run first. After saving `.claude-plugin/marketplace.json`, the file that turns a git repository into a plugin marketplace, she opens her shell in that repository and runs:

```bash
claude plugin validate .
```

The dot points the command at the current directory, the repository itself. The timing matters: once the marketplace file is in the repository, the plugin is published with no submission form in between, so she runs the validation before she pushes rather than after.